**Questions and answers about Zoho Solo for Claude**

**What does the Zoho Solo listing offer?**
It offers the Zoho Solo MCP Server, where MCP means Model Context Protocol. In the listing's words, the server "lets AI assistants manage day-to-day business operations using natural language."

**Are the Zoho Solo MCP Server and the Zoho Solo MCP connector different products?**
The Claude marketplace page uses both names for the same offering. Its short summary says "Zoho Solo MCP Server," and its longer description says "Zoho Solo MCP connector." Each is described as enabling AI assistants to handle daily business operations through natural language.

**Can it be used with Claude?**
Yes. The marketplace page includes an "Add to Claude" link that opens in a new tab.

**Does it handle financial data, or only contacts and schedules?**
Both appear among the data that the connector can work with. Expenses, invoices, and payments are named alongside contacts, tasks, and events, and the listing adds that it works with other business data as well.

**How many tools does it expose, and what are they called?**
Four tools are listed for the Zoho Solo MCP connector: `ZohoMCP_executeTool`, `ZohoMCP_getFeatures`, `ZohoMCP_getSchema`, and `ZohoMCP_listTools`.

**Does the listing explain what each tool does?**
No. The Zoho Solo page presents the four tools by name only.